# Legacy ZDR, Standard data retention, and EFS compared for CMEK

A Claude Platform workspace's data configuration decides whether it can take a customer-managed encryption key (CMEK). Three configurations matter: legacy zero data retention (Legacy ZDR), Standard data retention, and Enterprise Frontier Safeguards (EFS), which is in beta.

| Configuration | Zero data retention (ZDR)? | Accepts a key? | Data handling |
|---|---|---|---|
| Legacy ZDR | Yes | No | Anthropic doesn't store prompts or responses |
| Standard data retention | No | Yes | Data is kept for 30 days |
| EFS (beta) | Yes | Yes | Sealed Safety Data is written to storage the customer owns |

The "No" in the first row follows from what CMEK does. It encrypts stored data, and a Legacy ZDR workspace leaves Anthropic with no stored prompts or responses to encrypt.

EFS shows that ZDR itself isn't the obstacle. An EFS workspace is ZDR, yet it produces Sealed Safety Data, and Anthropic encrypts that data under the attached key before writing it to the customer's bucket. It is the only row with "Yes" in both columns, so a workspace that has to combine ZDR with a key uses EFS, not Legacy ZDR.

Two limits apply when reading the table. First, attaching a key has a lasting effect: data retention for that workspace can't be turned off afterward. Second, the table describes Claude Platform workspaces only. Claude Enterprise follows a different rule, under which an organization can use CMEK together with Claude Code ZDR.